`client.beta.user_profiles.create` in the Python SDK creates an end customer's user profile and marks it eligible for Enterprise Frontier Safeguards (EFS) in a single call. This is how a platform on Claude Models on Google Cloud (Google managed), where EFS is in beta, onboards a new end customer. The call takes the ID of Anthropic's eligibility list and the ID of the platform's default workspace.

```python
client = anthropic.Anthropic()

profile = client.beta.user_profiles.create(
    name="Example Co",
    policy_attestations={
        "efs_edc_20261119": {
            "type": "list",
            "eligibility_list_id": "elst_011CZkZEw1jJdr7oATSiWoB2",
        },
    },
    workspace_id="wrkspc_01JwQvzr7rXLA5AGx3HKfFUJ",
    betas=["platform-efs-attestation-2026-11-05"],
)
```